To learn how a review of sign-up from your connector (beta) turned out, look in the Claude Console, since the result isn't emailed. A rejection shows as **Not approved**, after which Anthropic support can give the reason and a new request is allowed. An ongoing review shows as **In review**. A dialog box confined to the test page shows as **Test link only**. **Live** signals that users get **Continue with Claude** in about 2 hours, so test from the listing when it appears. All four display in the connector row's **Sign-up with Claude** column.